An earnings date entered on a calendar may not hold, because such dates shift. The remedy is to check it again nearer the day, using the company's investor relations (IR) page and Bloomberg/FactSet. Companies that have pre-announced before, in either a positive or a negative direction, should also be tracked for pre-announce risk. Both warnings appear in the "Important Notes" of `catalyst-calendar`, an equity-research skill in Anthropic's anthropics/financial-services repository.